**Q: My internal validator for Claude API tool definitions rejects any key other than `name`, `description`, `input_schema` and `input_examples`. A colleague's PR failed on `strict`. Who's wrong?**

Your validator is too narrow. Those four keys make up a user-defined tool, but any single tool definition can also carry optional properties. They include `cache_control`, `strict`, `defer_loading` and `allowed_callers`, so add those to your allowed keys. The list isn't exhaustive, and the Tool definition properties reference has the full set.

One exception deserves its own rule in the validator. Computer use and browser use are client toolsets, meaning one nameless entry that declares a fixed set of member tools. A toolset accepts `cache_control` and `allowed_callers` on the entry and sets `defer_loading` for each member.